**Q: I track pharma pipelines for work and a colleague mentioned something called AdisInsight in the Claude marketplace. I assumed Anthropic built it. Is that right, and what does it cover?**

Springer Nature is the company behind it, not Anthropic. The Claude marketplace lists AdisInsight among its plugins and describes it as an "MCP server by Springer Nature." MCP stands for Model Context Protocol, and an MCP server is a service that connects Claude to outside tools and data.

According to its listing, AdisInsight provides intelligence in three areas: the drug development pipeline, clinical trials, and deals. Pipeline tracking, the work you describe, is the first of those three. The AdisInsight marketplace page carries an "Add to Claude" link.